**Reviewing a PR that adds Claude web search: which keys are core, which are extras?**

*A colleague pasted a big tool object into our Messages API call, and I'd like to trim it.*

Two keys identify the tool: `type`, which holds a version such as `web_search_20250305`, and `name`, which is `"web_search"`. These settings are optional:

- `max_uses` limits the number of searches.
- `allowed_domains` includes results only from the listed domains.
- `blocked_domains` never includes results from the listed domains.
- `user_location` localizes the results.

Check that the PR doesn't set both domain lists, since the tool takes one or the other and a request with both returns a 400 error. A trimmed definition could look like this:

```json
{
  "type": "web_search_20250305",
  "name": "web_search",
  "max_uses": 5,
  "blocked_domains": ["untrustedsource.com"]
}
```